A student building a study app for a university course wants to know, in code, whether a given Claude model can do a particular thing before the app asks for it. He worries that every feature will be reported in a different format and that he will need a separate parser for each.

In the Claude Models API, the `ModelCapabilities` object holds model capability information, and individual capabilities are reported with a small shared object called `CapabilitySupport`. That object has a single field, `supported`, a boolean that says whether the model supports the capability:

```json
{ "supported": true }
```

Because the same shape recurs for effort levels, server tools, thinking types and context management strategies, he can write one helper that reads `supported` from any `CapabilitySupport` object and returns true or false.